**How an automated finding re-enters the development pipeline**

A finding from an unattended monitoring run has to travel through the pipeline like any other piece of work. The AI-native SDLC playbook handles this in Stage 6 (Maintain) by having the Claude agent use the planning format that people use in Stage 1 (Plan). Its example carries a title, the line "Author: monitoring agent (status_5xx_rate, 3 sigma). Status: draft." and sections called Problem, Proposed outcome, Affected users and systems, Constraints, Action already taken, and Open questions. The file holding all of this is intent.md.